# Questions to Settle Before Signing Up for the Claude Team Plan

**Can one person use the Team plan alone?**
No. The Claude Team plan isn't intended for individual use, and it needs at least two members.

**Is billing monthly or annual?**
Both are offered. The choice is made during sign-up.

**My only address is @hotmail.com. Can I create the Team account?**
No. Whoever creates the account has to use a business email address, which rules out public domains like @hotmail.com, @gmail.com and @yahoo.com. Someone with a business address can create it, and a public domain can be added as a permitted domain for other members.

**If I upgrade from an individual Claude plan, will my organization ID stay the same?**
It depends on whether the upgrade flow shows the checkbox "Keep your personal account separate." If the checkbox is shown, the default is an in-place upgrade, which keeps the ID. If it's absent, you get a separate Team plan with a new organization ID. That is the outcome for paused plans, for plans using unsupported currencies, and for subscriptions purchased via the Apple App Store.

**My individual plan is paused. Does that matter?**
Yes. A paused plan is one of the cases where upgrading produces a separate Team plan rather than converting the existing organization.

**What happens to usage credits that I prepaid on my individual account?**
During an in-place upgrade to the Team plan, any prepaid usage credits on the individual account are refunded.